An auction house's developer runs a setup script for a new lot-description plugin and sees a conflict error. Nobody on the team remembers making a plugin with that name, and she is tempted to rename it and move on.

A `409` on an upload through Claude Platform's Plugins API almost never means the files were stored, but the code `plugin_name_taken` deserves a check first: her own earlier attempt may have created the plugin. If the response has `details.plugin_id`, she gets that plugin. It is hers if `created_by` is an `api_actor` with her key's `api_key_id`. If it is hers and `created_at` is not earlier than her first attempt, allowing for clock differences, she continues with it.

For any other `409`, she follows the failure table of the endpoint she called, Create a plugin or Create a version.